The play icon at the top right of a slide deck moved from standalone Claude Design (claude.ai/design) to Claude presents that deck full screen in a computer's browser. Presenting this way comes without a presenter view. The full-screen option belongs to slide decks only; other pages that were moved to Claude have no full-screen mode.